**`grep -n '.local/bin' ~/.zshrc` and `echo $0` after a Claude Code PATH fix**

These commands help on macOS and Linux when `claude` is still not found after you added Claude Code to PATH:

```bash
grep -n '.local/bin' ~/.zshrc
echo $0
```

The `grep` command, run with your shell's file name, prints the PATH line with its line number if it was saved. `echo $0` shows your shell, in case the line went to another shell's file. A stale terminal is also possible: a window already open keeps its old PATH, and an editor's terminal takes PATH from the editor. Open a new window, or quit and reopen the editor.